**One place for papers, data, and computation**

Dr. Okafor studies soil microbes. This month she has a stack of papers to survey, a set of measurements to analyze, and a sequence of computational steps to run on the results. She uses Claude for everyday writing and wonders which Anthropic product is meant for research work of this kind.

The answer is Claude Science. It runs literature reviews, data analyses, and computational workflows in Claude, and it is the product to choose when the task is to analyze literature and data. Each of her three jobs matches one of those uses: the paper survey is a literature review, the measurements call for a data analysis, and the processing steps form a computational workflow. Her next step is to set up Claude Science and bring the work there.